AI Fluency for pK-12 Train the Trainer is a Claude Academy course that looks at how to bring the 4D Framework (Delegation, Description, Discernment, and Diligence) to a room full of teachers. Its coverage runs from the start of a session, where the facilitator opens an honest conversation about AI, through to committing to a real task.